A plain-English document about the lawyer's own team, open to editing, with no YAML config file ever shown: that is the intended result of setting up Anthropic's commercial-legal plugin. The conversation that produces it is supposed to feel like onboarding a sharp new paralegal, and it concerns this specific team's handling of commercial contracts instead of contracting practice in the abstract. These aims are the stated purpose of the cold-start-interview skill in anthropics/claude-for-legal.